Writing a setup script for a recipe-planning app, a Python developer wants the app's assistant to run its model requests in the US, and he wants the script to print a confirmation that the choice was saved.

Claude Managed Agents (beta) handles both in a single call. An agent is the reusable configuration that sessions reference by ID, and its `model` parameter accepts an object. Adding `inference_geo` with the value `"us"` to that object pins the agent to US inference:

```python
agent = client.beta.agents.create(
    name="Geo-pinned assistant",
    model={
        "id": "claude-opus-5-6",
        "inference_geo": "us",
    },
    system="You are a helpful assistant.",
)

print(f"Inference geo: {agent.model.inference_geo}")
```

No second request is needed for the confirmation. The create response returns the value inside the agent's model object, which the Python SDK exposes as `agent.model.inference_geo`.